**Worked example: following delivery health over time**

This illustration follows one hypothetical Anthropic telemetry destination (an OTLP/HTTP endpoint that receives exported spans) as seen through the `anthropic_telemetry_destination` data source of Anthropic's Terraform provider. It tracks the three fields of `delivery_health.traces` and the top-level `updated_at`.

**Before any delivery.** All three health fields are null: `last_success_at` because nothing has succeeded, and `last_error` and `last_error_at` because nothing has failed.

**A delivery succeeds.** `last_success_at` takes the time of that delivery. The two error fields remain null.

**A delivery times out.** `last_error` becomes `timeout` and `last_error_at` records when. These two fields always change together.

**The next delivery fails differently.** The endpoint answers with a 503, so `last_error` now reads `HTTP error (status 503)` and `last_error_at` moves with it. Other messages that can appear include `temporary DNS failure`, `TLS failure`, `connection failure`, `redirect (status 301)` and `invalid address`, the last of which covers both a hostname that doesn't exist and an address that isn't publicly routable.

**Delivery recovers.** `last_success_at` advances, but success does not clear the error fields, which still show the 503. Comparing times settles the question: since `last_success_at` is later than `last_error_at`, a delivery has succeeded since that failure.

Changes to `delivery_health` never moved `updated_at` in this sequence, because it records the last change to configuration or state. An update that sets a header value would always move it, even with an unchanged value, and so would an update that changes the workspace list. Adding or removing a single workspace on the list would not.